`run(call)` in the Python reference custom tool loop for Claude Managed Agents executes a tool through the developer's `call_tool` function and reports an exception to the session as an error result. Its `send` helper retries failed sends. The simple streaming loop has neither protection and stops on a tool error or a failed send.

```python
async def run(call) -> None:
    is_error = False
    try:
        text = await call_tool(call.name, call.input)
    except Exception as error:
        text, is_error = f"Tool failed: {error}", True
    await send(
        {
            "type": "user.custom_tool_result",
            "custom_tool_use_id": call.id,
            "content": [{"type": "text", "text": text or "(no output)"}],
            "is_error": is_error,
        }
    )
```